One slow attempt does not, by default, fail a Claude API call made with the Anthropic TypeScript SDK. After an attempt runs past the `timeout` limit, the SDK sends the request again, and it does so two times unless retries are configured otherwise. Should the final try exceed the limit as well, your code receives an error from the `APIConnectionError` family, namely its subclass `APIConnectionTimeoutError`.